**Why an MCP authorization code alone yields no token in Claude for Microsoft 365**

Someone holding only the authorization code from an MCP connector sign-in in the Claude for Microsoft 365 add-ins cannot exchange it for an access token. The token endpoint also demands a random secret that the add-in created on the user's machine and placed in browser session storage. At the start of sign-in the identity provider receives just a SHA-256 hash of that secret, and an exchange lacking the original is refused. The secret is the verifier of Proof Key for Code Exchange, or PKCE.